Suppose a token reaches a system connected through Claude Tag's Federated agent access with a good signature, the right issuer, the expected audience and an unexpired `exp`. It can still have been issued to a different organization. All Claude Tag organizations share one issuer, and their AWS tokens share one audience, so none of those values points to a particular customer. What ties the token to your organization is its subject, the `sub` claim, or the `tenant` claim, and checking it is required in each verifier, trust policy and attribute condition.